A 1-page brief to take to an attorney accompanies the triage when the user is not a lawyer. It summarizes the right at issue, the posture, the facts and evidence, the factors surfaced, the defenses flagged and three questions for the attorney. With it comes a caution that this is research rather than legal advice, citing patent treble damages, unfair-competition fee awards, Rule 11 sanctions for baseless assertions and declaratory-judgment exposure from threatening letters. A Non-lawyer role under `## Who's using this` triggers this step, the non-lawyer gate of `/ip-legal:infringement-triage` in Anthropic's claude-for-legal repository.